**Finding what a desktop Claude Code session left on disk**

An administrator searching a computer for local session data has three spots to check. The folder `<project-root>/.claude/worktrees/`, or the one chosen under **Worktree location**, usually holds worktrees. The Claude Desktop data folder holds further data. And `~/.claude/projects/` (with `~` meaning `%USERPROFILE%` on Windows) holds transcripts, shared with those from Claude Code in the terminal. Together these are the storage locations of Claude Desktop's Code tab.